**A shared request template that fails on one model**

Picture code that attaches a list of backup models to every Claude API call and gets a 400 error for one model only. Changing to `fallbacks: "default"` doesn't bring rerouting either: declined requests stay declined. The model is Claude Haiku 5.5, which lacks server-side fallback. It also lacks fallback credit, so a manual retry elsewhere after its refusal is charged in full for writing the new model's cache.